**If I tell Claude Code to read both CLAUDE.md and AGENTS.md, what order do they load in? My CLAUDE.md already imports AGENTS.md, and I don't want it in context twice.**

It won't be duplicated. The value you want for the **Project instructions** setting in `/config` (Claude Code v2.1.277 or later) is `claude-md-and-agents-md`. With it, Claude reads both kinds of file together, directory by directory: each directory's `CLAUDE.md` files come first, and that directory's `AGENTS.md` follows them.

Claude Code keeps track of what it has loaded and skips an `AGENTS.md` that is already in. That covers a `CLAUDE.md` with an `@AGENTS.md` import like yours, and also a `CLAUDE.md` that is a symlink to `AGENTS.md`.